**Planning note: where one engineering week goes on a multi-turn Claude agent**

The goal is a lower cost per conversation. The order below follows Anthropic's tau2-bench retail measurements, which used the earlier models Claude Opus 5 and Claude Sonnet 5.

**Monday: caching.** Check whether the agent resends its history uncached. Anthropic's layout used two prompt cache breakpoints, the first on the system prompt and the second on the latest message. With nothing else toggled, Claude Sonnet 5 at default effort cost $0.062 USD a task instead of $0.223, a 72% saving over three runs each. Record accuracy as well. The pass rate was 76.0% cached and 79.2% uncached, and every cached run scored at or below every uncached run, although the gap lay within run-to-run spread and was too small to measure at that sample size.

**Tuesday and Wednesday: effort and model.** With caching already on, Anthropic's first search with the Claude API skill's `hillclimb` command started from Claude Opus 5 at default effort, $0.142 USD a task. Setting effort to `low` removed 17% of that. Moving to Claude Sonnet 5 at `low` removed 61%, landing at $0.055 USD with a 75.4% pass rate. The cheaper model was the larger of the two levers, so give it the most evaluation runs.

**Thursday: conversation shape.** Log the turns per conversation and the size of the cached prefix. On Anthropic's workload, those two quantities set the cost per task.

**Friday: prompt wording, if time remains.** Wording did not set the cost there. The search's savings came from effort and model, and the usage data confirmed the mechanism behind each one.